AWS SigV4, like any scheme in which the client computes a request signature from the secret, does not work with a Claude Managed Agents `environment_variable` vault credential. Code in the sandbox holds only an opaque placeholder, and the real secret is substituted at egress. The client therefore signs with the placeholder, and the service rejects the request.